The owner of a two-person bookkeeping firm has no Apollo connection and assumes that prospecting with Claude is closed to her until she gets one.

The grow-pipeline skill in Anthropic's small-business plugin tells Claude not to treat a missing Apollo connector as a blocker, because web research plus a customer export is a designed path. Apollo (or Clay) plus HubSpot is the full path, but the skill also runs without them.

With no connectors at all, she uploads a CSV of her customers, and Claude combines it with web research. The results are a ranked prospect list and drafted outreach that she sends by hand. The log of who was contacted lives in a spreadsheet, so the next run knows whom she already reached. The skill says of this route, "That is a real run."